**Q: I heard Claude's web fetch tool has built-in safeguards, so I figured it's safe to switch on in any app. Is there still a risk?**

Yes, residual risk remains. The concern is data exfiltration, meaning sensitive data leaking out through a fetch. It arises when the web fetch tool is enabled in an environment where Claude processes untrusted input alongside sensitive data. Claude Platform does include safeguards, such as limiting fetches to URLs that have previously appeared in the conversation, but these reduce the risk without eliminating it. Use web fetch only in trusted environments or when the data being handled is non-sensitive, and weigh the remaining risk carefully before you enable it.